A developer of a note-taking app for Zoom wants it to show meeting details during a call and a plain notes list when it is opened from the Home tab. His code needs to know where it was opened.

According to the zoom-apps-sdk skill in the partner-built Zoom plugin for Claude, the Zoom Apps SDK reports this in `runningContext`, a field of the `config()` response:

```javascript
const configResponse = await zoomSdk.config({
  capabilities: ['getMeetingContext'],
  version: '0.16'
});
console.log('Running context:', configResponse.runningContext);
```

The value `inMeeting` means the meeting sidebar, the most common surface, where full meeting APIs are available. `inMainClient` means the main client panel, the Home tab, which has no meeting context APIs. `inWebinar` means the webinar sidebar for a host or panelist, with meeting and webinar APIs. He shows the notes list for `inMainClient` and skips meeting calls there.